**Surely turning down an AI idea is the safe option, so the ai-governance-legal plugin only asks for attorney review on approvals, right?**

That's mistaken. The use-case-triage skill in the ai-governance-legal plugin (anthropics/claude-for-legal) applies a symmetric gate when the user's Role is Non-lawyer and a NOT APPROVED classification would cut off a proposed use case. Claude asks whether an attorney has reviewed the matter and is told not to continue without an explicit yes.

The skill reasons that wrongly rejecting a use case is also a consequential error and that the business will push back whatever the triage call. It describes a non-lawyer's hard no on the plugin's behalf, with no attorney in the loop, as "the mirror failure of a non-lawyer issuing a hard yes."